**Who picks the tools: the application or Claude?**

If an application built on the Claude API switches modes, gains access to a new resource, or needs to take a capability away, its own code knows that the tool set has changed and should announce it. That need for control is met by mid-conversation tool changes (beta), expressed as `tool_addition` and `tool_removal` blocks in system-role messages. The opposite case is a large library in which only a few tools matter for a given request and Claude should locate them itself. Discovery of that kind is the job of the tool search tool.